`ending_at` is optional on Claude Enterprise Analytics API cost and usage requests. Without it, the range ends at whichever comes first: the current time, or 31 days after `starting_at`. That end point can be later than `data_refreshed_at`, the timestamp included in cost and usage responses. Data after the timestamp is incomplete, and data from before it might also be incomplete.